Steering a remote participant's camera, arranging the gallery and controlling the local camera device are three advanced video jobs in a Zoom Meeting SDK app, and each has its own helper. Panning, tilting and zooming a remote camera belongs to `IMeetingCameraHelper`, the only one of the three listed as cross-platform. Setting the gallery video order in a batch belongs to `ISetVideoOrderHelper`, and local camera device control belongs to `ICameraController`; both work on Windows only. The partner-built Zoom plugin in anthropics/knowledge-work-plugins calls these "Level 3" helpers in its `video-advanced.md` guide and says that all three come from `IMeetingVideoController`.